`app.kubernetes.io/component=gateway` is the label for listing a Claude Enterprise MCP tunnel's pods on Helm after a certificate authority (CA) change. Wait for the rollout to end and for this list to show no old pod:

```bash
kubectl -n mcp-tunnel get pods -l app.kubernetes.io/component=gateway
```

Docker Compose has a different signal: `docker compose logs --since 1h mcp-proxy` must show `TLS certificate reloaded` with a time after setup ran. If 2 minutes pass without it, create the proxy and tunnel client containers again. Added hosts each need a copy of the new certificate.